The Compliance API from Anthropic supports three operations on Cowork and Claude Code sessions that run on users' machines. It can list sessions across the organization, fetch the metadata of one session, or pull a session's transcript. All three work with the organization's existing Compliance Access Key. Anthropic announced this on August 11, 2026, in beta for Enterprise organizations.